A valid `CLAUDE_CODE_SESSION_ACCESS_TOKEN`, the signed JWT given to Claude Code sessions in self-hosted environments (public beta on Team and Enterprise plans), proves that Anthropic issued it for one specific session in one specific environment. It also shows how the session was created: by a user in your organization, or by your organization's service identity, which is how Claude Tag channel sessions start. It does not prove which process on the runner host is presenting it. Any code Claude runs, and any tool or MCP server the session starts, can read the variable and send the token.